**Why a few prompts survive blanket approval**

A data engineer, Tomás, has Claude Code read exports from a shared network location. He set up a script that approves tool calls automatically, but Claude Code keeps asking him before those reads.

Nothing is broken. His script is a hook, a shell command that Claude Code runs at a set point in its lifecycle. A hook from a settings file or a plugin's `hooks/hooks.json` that returns `"allow"` can't suppress the permission prompt in four cases:

- Reads from network paths
- MCP tools marked `requiresUserInteraction`
- Calls to tools that an Agent SDK app marks `always_ask`, unless the permission mode approves the call
- Connector tools that the organization set to `ask`, in sessions where that setting reaches Claude Code

Tomás's reads fall under the first case, so his hook's approval doesn't remove the prompt, and he answers it himself.